While wiring company logins into a brewery's batch-tracking agents, a developer types `test` as the provider's label, planning to pick something better after the pilot group has used the server for a few weeks.

That choice should be made now. On a self-hosted Claude Managed Agents server, the `name` field of an issuer entry (the block under `auth.issuers` in the settings file that describes an OpenID Connect provider) is recorded as part of the creator of each resource. Once people have created resources, it shouldn't change.

```yaml
auth:
  issuers:
    - name: okta
```

The label also appears in the logs. For every request that a token authenticated, the server logs `auth=oidc`, the issuer's `name`, and the caller's subject as `sub=`. A descriptive value such as `okta` tells whoever reads a log line which provider signed the token.